Recursive schemas aren't supported in Claude structured outputs. Recursion that uses `$defs` or `definitions` returns a 400 error. A reference to the root schema (`"$ref": "#"`) outside those two keywords is accepted by the API, but recursion remains unsupported. A tree should be returned as a flat array whose items each name their parent. Some rules differ on Claude 5.5 and earlier models.

```json
{
  "type": "array",
  "items": {
    "type": "object",
    "properties": {
      "name": { "type": "string" },
      "parent": { "type": ["string", "null"] }
    },
    "required": ["name", "parent"],
    "additionalProperties": false
  }
}
```